One UTC calendar day is all that a request to the Claude Code Analytics API returns. Asking for 2025-09-08 yields metrics for September 8 and nothing from the days after it. The date is mandatory, written as YYYY-MM-DD and sent as a string in `starting_at`. Two further inputs may be left out: an integer page size, `limit`, and a string cursor from an earlier response, `page`. Those three are the request parameters of the Admin API endpoint `/v1/organizations/usage_report/claude_code`.